**Atlar connector: search and get tools**

The Atlar connector gives Claude access to live data in Atlar, a treasury platform for finance teams. Among the tools in its Claude marketplace listing are one that begins with `search_` and four that begin with `get_`:

```
search_accounts
get_account_groups
get_payment_details
get_transaction_details
get_treasury_policies
```

Their names refer to accounts, account groups, payments, transactions and treasury policies. Bank accounts, payments, transactions and treasury policies all appear in the listing's examples of data that Claude can query.